`anthropic.Anthropic()` creates the Python SDK client used to call the Admin API for a Claude Enterprise organization. With the Admin API key stored in the `ANTHROPIC_API_KEY` environment variable, this loop prints the organization's members, newest first, showing the ID, email and role of each:

```python
client = anthropic.Anthropic()

for user in client.organization.users.list(limit=20):
    print(f"{user.id}: {user.email} ({user.role})")
```

Here `limit=20` is the page size, and iteration fetches further pages.